**I'm new to this. What do I put in the URL to say which group's Claude Code settings should be deleted?**

You put the RBAC Group's ID there. The endpoint `DELETE /v1/organizations/claude_code/managed_settings/rbac_groups/{rbac_group_id}` has a single path parameter, `rbac_group_id`. It is a string, and the value starts with the prefix `rbac_group_`. With an ID such as `rbac_group_012rppKaSVsmTo6NqRDXQXNF`, the request line becomes:

```
DELETE /v1/organizations/claude_code/managed_settings/rbac_groups/rbac_group_012rppKaSVsmTo6NqRDXQXNF
```

This call is part of the Claude Code Managed Settings API, a beta available only to Claude Enterprise organizations, so it also needs the `anthropic-beta: ce-claude-code-managed-settings-2026-10-06` header.